Beatriz manages identity for a retail company. A developer forwards her a line that appeared while he was signing in with the browser from Claude Code:

```text
ask your administrator to add the address ending in /gateway-sign-in/callback
```

In an organization managed from the Enterprise Admin Console, Claude Code shows this hint during browser sign-in with a gateway, an Amazon Bedrock proxy, in-app Workforce Identity sign-in, or browser sign-in used in place of the `broker` flow. The thing to check is the sign-in page, so Beatriz asks the developer what it said.

If the page says that the redirect address isn't registered, she registers the redirect URI for the terminal. If the organization's sign-in flow is `broker`, she adds the redirect URI for browser sign-in.